For self-hosted Claude Managed Agents on Microsoft Foundry, legacy zero data retention (Legacy ZDR) covers the model calls made by your server just as it covers other Foundry calls. The condition concerns one subscription in particular: Legacy ZDR must be enabled for the Azure subscription that holds your Foundry resource. Having it on some other Azure subscription, or having ZDR on a Claude Console organization, doesn't meet that condition.